A freelance designer, Ingrid, has finished a restaurant website on her large desktop monitor. The owner expects most visitors to look up the menu on their phones, and Ingrid needs to know whether the layout holds together on small screens and at one unusual size used by a display in the lobby.

The Chrome DevTools plugin in the Claude marketplace can emulate mobile devices and custom viewports to test responsive designs. A viewport is the visible area in which the browser shows a page, and a responsive design adapts to that area. Mobile emulation covers the phone case, and a custom viewport covers the lobby display. One example prompt from the plugin's listing fits her first check: "Take a screenshot of the homepage on a mobile viewport".